**Q: FDA oversight of AI in life sciences: what are the main items to plan for?**

Six key considerations appear in Anthropic's Enterprise AI Transformation Guide for Life Sciences:

- Pre-market submission requirements
- Clinical validation
- Labeling
- Post-market surveillance
- Adverse-event reporting
- Managing modifications under a predetermined change control plan

The guide raises these points in connection with AI that meets the definition of a medical device, including software as a medical device (SaMD), which needs FDA clearance or approval before deployment. It advises organizations to plan their governance with this oversight in mind even when their first AI applications don't qualify as devices.